**Q: How does a Claude Managed Agents agent on Amazon Bedrock reach an MCP server?**

It connects through an Amazon Bedrock AgentCore gateway. In the beta Create Agent endpoint (`POST /anthropic/v1/agents`), add an entry to `mcp_servers` with three fields: `type` set to `"aws_agentcore_gateway"`, the gateway's ARN in `gateway_arn`, and a unique `name` of 1 to 255 characters.

```json
"mcp_servers": [
  {
    "type": "aws_agentcore_gateway",
    "gateway_arn": "arn:aws:bedrock-agentcore:us-east-1:123456789012:gateway/tickets-abcde12345",
    "name": "tickets"
  }
]
```

The `name` is what `mcp_toolset` configurations in the agent's `tools` reference, and each server needs such a reference or it is rejected. Each server of an agent must also name a different gateway, so two entries cannot share one `gateway_arn`.